Ending a call early is the recommended cleanup for async tools on the Claude Messages API, where a slow call stays open while its latest `tool_result` has `status: "running"`. It applies when the application stops work on a conversation, for example because the user cancelled or the process is shutting down, and can no longer deliver the call's real outcome. The API never demands it. Skipping it carries a risk, though: when the conversation is sent again, Claude might wait for a result that never arrives.